**My JSON serializer writes `null` for unset fields, and the vault API tells me to "omit the field instead". What does it want?**

It wants the key absent from the payload. On Claude Managed Agents (beta) environment variable credentials, `injection_location` controls whether the secret is substituted into request headers (`header`) or the request body (`body`). An explicit `null` for the object, or for either field, returns a 400 error with that message. Configure the serializer to drop unset keys.

```json
{"injection_location": {"header": true, "body": null}}
```

The payload above is rejected, and removing `body` fixes it. A second rule also yields a 400: at least one location must remain enabled, so any create or update that would disable both `header` and `body` fails.